**`redirectHost` in Claude Desktop OIDC sign-in settings**

`redirectHost` sets the host named in the redirect URI of Claude Desktop's browser sign-in, which has the form `http://<host>:<port>/callback`. It accepts `127.0.0.1`, the default, or `localhost`. Claude Desktop v2.110.0 (2026-09-15) added it to `bootstrapOidc`, `inferenceGatewayOidc` and `inferenceVertexWorkforceOidc` for identity providers that accept only `localhost`. The URI registered with the identity provider must match the one in use exactly. Earlier releases ignore `redirectHost` and continue with `http://127.0.0.1:<port>/callback`, so sign-in on them still fails against a `localhost`-only registration until they update.